**Design note: the XML contract between prompts and parser in the orchestrator-workers recipe**

The Claude Cookbook's Python orchestrator-workers recipe links its LLM calls through XML. The orchestrator, which plans subtasks, and the workers, which perform them, are each shown the precise format to answer in, so the code can parse replies dependably. The tag names in the prompts are identical to the names the code later passes to `extract_xml(text, tag)`, the regex helper that returns a tag's content.

On the planning side, `ORCHESTRATOR_PROMPT` opens with "Analyze this task and break it down into 2-3 distinct approaches", places the request through `{task}`, and asks for two blocks. One is `<analysis>`. The other is `<tasks>`, containing entries shaped like this one from the prompt:

```xml
<task>
<type>formal</type>
<description>Write a precise, technical version that emphasizes specifications</description>
</task>
```

The code mirrors that layout. It extracts both blocks from the orchestrator's reply, then lets `parse_tasks()` convert the task entries into dictionaries:

```python
analysis = extract_xml(orchestrator_response, "analysis")
tasks_xml = extract_xml(orchestrator_response, "tasks")
tasks = parse_tasks(tasks_xml)
```

On the execution side, the worker template is built to give full context. A worker learns the overall job, the style assigned to it and the guidelines for that style:

```python
WORKER_PROMPT = """
Generate content based on:
Task: {original_task}
Style: {task_type}
Guidelines: {task_description}
Return your response in this format:
<response>
Your content here, maintaining the specified style and fully addressing requirements.
</response>
"""
```

Its answer is read with `extract_xml(worker_response, "response")`. Three names therefore form the interface between prompt text and extraction code: `analysis` and `tasks` for the orchestrator, `response` for every worker.